**A tool runner message with zero token usage (Go)**

Code that logs token usage for each message of a tool run in the Anthropic Go SDK may meet a message whose top-level `Usage.InputTokens` and `Usage.OutputTokens` read 0. If its `StopReason` is `compaction`, look in `Usage.Iterations` for what it cost and in the first content block for the summary text. Such a message leaves the `MaxIterations` count untouched and comes through the loop the same way as the others. It is the compaction response, produced by `runner.CompactBeforeNextTurn()` under the `compact-2026-09-04` beta.